Imagine a slow custom tool in a Claude Managed Agents (beta) session: by the time the client answers, the server has archived the thread (one agent's isolated event stream) that asked for it. The server can refuse that `user.custom_tool_result` with a 400. A client tracking dynamic workflow runs should survive this, log the tool's name with the error text, and read the next event. The TypeScript handler around the send treats it as an `Anthropic.BadRequestError`:

```typescript
} catch (error) {
  if (!(error instanceof Anthropic.BadRequestError)) throw error;
  console.log(`Answer to ${event.name} refused: ${error.message}`);
}
```